Companies that build with Claude often also need data platforms and infrastructure such as Snowflake or Vercel. For those holding an Anthropic commitment, part of it can be directed to such partners with no new budget request, through Claude Marketplace. The option was not open to everyone when Anthropic described it on September 23, 2026. It was in limited preview, and checking eligibility meant speaking with the account team or submitting a request.